**Q: My understanding is that the mcp-builder skill only cares about schemas for what goes into a tool, and the output is just free text. Is that right?**

No, it covers outputs too. Anthropic's mcp-builder skill, which guides Claude in building MCP (Model Context Protocol) servers, gives two pieces of advice on output schemas. The first is to define an `outputSchema` where possible for structured data. The second is to use `structuredContent` in tool responses, which the skill identifies as a TypeScript SDK feature.

The stated reason is that this helps clients understand and process tool outputs. Note the qualifier on the first item: the skill says "where possible", so `outputSchema` is not presented as an unconditional requirement for every tool.